**Diagnosis, diff, code: the evidence order for history edits**

The API's diagnosis, the request-body diff and the harness code are the three places where a developer finds edits that invalidate preserved thinking. Preserved thinking is the Claude API check, run on models such as Claude Fable 5.2 and Claude Opus 5.5, that ties each `thinking` block to the conversation that produced it. As evidence, the API's own diagnosis of a replayed request ranks highest. A diff of consecutive request bodies from one conversation ranks second. Reading the harness, meaning the application code that builds the requests, ranks third.